Delegation is paired with Diligence in one loop, and Description is paired with Discernment in another. A person who wants to study these two loops, and to learn how to teach the 4Ds, will find them in a Claude Academy course. Its title is Teaching AI Fluency, and its 12-question final quiz includes both loops among its topics.